The path `/mnt/session/outputs/` receives deliverables during a Claude Managed Agents (beta) outcome session. An outcome states what "done" looks like, and the agent iterates on an artifact, such as a report or a dataset, while a grader scores it against a rubric. The agent writes that artifact into this directory. One exception applies: the directory does not exist on self-hosted sandboxes, so code for a self-hosted session cannot rely on it.